**Q: So the prospect-intake skill leaves everything in markdown unless I ask for Word or PDF?**

Yes. The prospect-intake skill in Anthropic's Claude for Financial Advisors plugin writes its outputs as markdown files. At the end, Claude asks whether you would like the two prospect-facing pieces, the Prospect Summary (output A) and the What-to-Expect Memo (output C), converted to .docx or .pdf. It is told not to create either format unless you ask for it. The Analyst Handoff (output B) is an internal document for the firm's analyst team, and markdown is fine for it whether or not you convert the other two.